When a solar installer's site-survey tool launches a big batch, its webhook endpoint and main event stream fill with status changes. The code treats them all as the lead agent's, so one worker terminating makes the whole conversation look closed.

The batch is a workflow run from dynamic workflows in Claude Managed Agents (beta, `managed-agents-2026-04-01`). Like any child thread, each thread of the run has its lifecycle events cross-posted to the primary thread, and its thread webhooks are sent. Lifecycle means `session.thread_created` and the `session.thread_status_*` events. Message events are not cross-posted.

A status event seen on the primary stream may therefore describe another thread. The `session_thread_id` field identifies which one, so the handler should compare it first. In Python, with the primary thread's ID kept in `primary_id`:

```python
is_primary = event["session_thread_id"] == primary_id
```